**ngrok plugin: creation tools**

The ngrok plugin's tool list in the Claude marketplace has five creation tools, each named with the prefix `gw_create_`:

```
gw_create_cloud_endpoint
gw_create_ip_policy
gw_create_ip_policy_rule
gw_create_secret
gw_create_vault
```

Their names point to the objects they create: a cloud endpoint, an IP policy, an IP policy rule, a secret and a vault. IP policies and IP policy rules each have their own separate tool.